**Q: I thought a plugin's hooks only switch on once someone uses one of its skills. Mine fire all the time, even when nobody has run `/my-plugin:review`. How do I stop that?**

Plugin hooks in Claude Code aren't tied to the plugin's skills or commands. They get registered as soon as a session loads the plugin, and from that moment they fire whenever their events occur. What you're seeing is normal.

To make a hook run less often, narrow its `matcher`. For instance, a `PostToolUse` hook with `"matcher": "Write|Edit"` runs after both of those tools, while `"matcher": "Write"` limits it to `Write`. Run `/reload-plugins` or start a new session after editing `hooks/hooks.json`.